**Can I handle my Instagram messages from inside Claude instead of opening the app every time?**

Yes. The Claude marketplace lists a plugin called Instagram that lets you answer Instagram DMs (direct messages) and comments from Claude. You sign in with Instagram, and your conversations and comments then become visible to you in Claude. Sending is tied to your approval: the replies that go out are the ones you approve. The Instagram plugin handles both DMs and comments, so one sign-in covers the two kinds of messages that you may need to answer.